A newly elected school board member is reading through the paperwork for the district's AI rollout and asks a basic question: does each teacher agree to separate terms, or does the district sign once for everybody?

For Claude for Teachers for schools and districts, the school or district holds the terms and the privacy agreement. Anthropic provides K-12 Terms and a Data Processing Agreement at the school and district level. The reason is consistency: one set of FERPA-aligned commitments applies across the entire organization. In practice, a school or district administrator accepts the K-12 terms and the student data privacy agreement during setup, and the educators and staff brought into the centrally managed organization fall under that single set of terms.